It's the evening before go-live, and a desktop support lead at an insurance brokerage is writing his checklist. He expects tickets asking how to install the app, where to get help and what to do first.

The launch is Claude Cowork, where users delegate multi-step tasks to Claude and get finished work back. Three things belong on launch day. First, send the onboarding guide with install instructions for the Claude Desktop app, or confirm that the app was already pushed via MDM, the tool that IT uses to deploy software to managed devices. Second, announce the support channel and the office hours schedule. Third, have champions, the early adopters chosen in each department, available in their departments to help with first-time setup and answer questions.

Since his team pushed the installer last week, his morning email confirms that the app is already installed.